Tool Use and Integration is a category of the Claude Cookbooks (GitHub repository anthropics/claude-cookbooks) that teaches how to integrate Claude with external tools and functions to extend its capabilities. It lists three notebooks: a customer service agent in `tool_use/customer_service_agent.ipynb`, calculator integration in `tool_use/calculator_tool.ipynb`, and SQL queries in `misc/how_to_make_sql_queries.ipynb`.